A team runs a server-maintenance agent whose restart function is executed by an SDK helper that they installed a while ago. They plan to require approval for restarts by changing only the agent's configuration.

In Claude Managed Agents, that change means setting `permission_policy` to `always_ask` or `auto` on a custom tool, a tool that runs in your own application. When the SDKs' session tool runner or environment worker serves that tool, upgrade to the latest SDK before setting either value. An older SDK can run every call, even a denied one, so the restart could happen despite the policy.

The latest SDK holds a call whose `evaluated_permission` is `ask` until your code sends its `user.tool_confirmation`. The types for the new permission fields also need that release. The team's order of work is to upgrade the SDK first and change the policy second.